A graduate student in geology is drafting a literature review from papers saved as PDFs. Every claim in her thesis must be attributed, so a summary that arrives from a black box is of little use to her.

Her lab's Python tool calls Claude with Amazon Bedrock, and Claude's citations feature suits her work. It is particularly valuable in professional, academic and research contexts where accuracy and source attribution are critical, because it turns Claude into a transparent research assistant that shows its work.

To use it, the tool adds `"citations": {"enabled": True}` to the `document` dictionary that carries a paper's bytes. The response then includes citation data beside the regular text, identifying the document, the page numbers and the exact passage supporting each statement. She can read the passage herself before attributing the finding in her review.